**Shouldn't `new_tab` take a URL, and `close_tab` just close the current tab if I get no ID?**

Neither holds in Claude's browser use tool (`browser_toolset_20260801`). `new_tab` takes no input; it opens a tab and makes it active. `list_tabs` also takes no input and reports the tab inventory. `switch_tab`, which activates a tab, and `close_tab` both require `tab_id`.

When any of the four succeeds, return exactly one `browser_state` block listing the tabs open after the call, with no text or image. After closing `tab-2` of two tabs:

```json
{
  "type": "browser_state",
  "tabs": [
    {
      "tab_id": "tab-1",
      "title": "Documentation",
      "url": "https://example.com/docs",
      "active": true
    }
  ]
}
```